**First week with Claude, and my company uses Microsoft Foundry. I want to have it describe diagrams. Is that limited to certain models there, and which API do I call?**

Call the Messages API, and use whichever Claude model you have. On Microsoft Foundry, vision (the feature that lets Claude take an image as input and analyze it) is available through the Messages API for all models, and its status is stable. You put the diagram in a user message as an `image` content block, preferably ahead of your text question when your use case allows that order. Supported file types are JPEG, PNG, GIF and WebP. Microsoft Foundry doesn't carry the base64-only restriction that Amazon Bedrock has.